`.rateLimited` and `.timeout` are cases of Apple's `LanguageModelError` that Claude for Foundation Models (beta Swift package, OS 27 betas) maps some Claude API errors onto. Rate limit errors (HTTP 429) and overloaded errors (HTTP 529) both become `.rateLimited`. A request that runs past the configured timeout becomes `.timeout`. After catching `.rateLimited`, apps commonly fall back to `SystemLanguageModel` for that turn, queue the request, or offer the user a retry.